# How to set up and load a custom Claude Code channel in TypeScript

A Claude Code channel is an MCP server that pushes outside events into a session. Channels are in research preview, and Team and Enterprise organizations must explicitly enable them. These steps set up a channel named `webhook` with Bun.

**1. Install the dependencies.** The one hard requirement is the `@modelcontextprotocol/sdk` package on a Node.js-compatible runtime, so Node or Deno can replace Bun.

```bash
mkdir webhook-channel && cd webhook-channel
bun add @modelcontextprotocol/sdk zod
```

The `zod` package comes along because the example code for permission relay, which forwards tool approval prompts to a remote channel, imports it directly.

**2. Declare the channel in `webhook.ts`.**

```ts
import { Server } from '@modelcontextprotocol/sdk/server/index.js'
import { StdioServerTransport } from '@modelcontextprotocol/sdk/server/stdio.js'

const mcp = new Server(
  { name: 'webhook', version: '0.0.1' },
  {
    capabilities: { experimental: { 'claude/channel': {} } },
    instructions: 'Events from the webhook channel arrive as <channel source="webhook" ...>. They are one-way: read them and act, no reply expected.',
  },
)

await mcp.connect(new StdioServerTransport())
```

The `claude/channel` key under `experimental` turns an ordinary MCP server into a channel. The code that receives events and forwards them to Claude goes after the `connect` call.

**3. Register the server.** Claude Code learns how to start the server from your MCP config. A project-level `.mcp.json` in the same directory takes a relative path:

```json
{
  "mcpServers": {
    "webhook": { "command": "bun", "args": ["./webhook.ts"] }
  }
}
```

For user-level config in `~/.claude.json`, write the full absolute path so that the server can be found from any project.

**4. Start a session.** The approved allowlist doesn't include custom channels during the research preview, so load yours with the development flag:

```bash
claude --dangerously-load-development-channels server:webhook
```